A museum's audio-guide question service used to send its full collection handbook with every Claude API request. The developer moved the handbook behind a tool, so the model fetches parts when it needs them. Cost per task fell, but across repeated eval trials the service now misses questions that depend on handbook rules it has to go looking for.

This change should be reverted. A cost lever that saves money while giving back accuracy does not count as an optimization, because Claude API spend is optimized as cost per completed task, with cost and quality read together. A failed answer still bills its tokens, then the retry, then whatever the failure costs downstream.

The developer backs out the diff and writes down why: which lever it was, what it saved and which cases it lost. The next lever is measured against the previous kept configuration.